An engineering manager at an online shop keeps a pinned chat message: "Get two approvals on checkout code, and make sure one is from the payments team." People forget the second half. Claude Approvals can enforce both parts when the rule's `seats` in `.claude/approvals.yml` is written as a list of sets.

```yaml
# under rules
  - purpose: "Checkout takes two people, one from payments."
    paths: ["checkout/**"]
    verdict:
      claude: comments
      seats:
        - { count: 2, from: humans }
        - { count: 1, from: acme/payments }
```

Each set has two keys. `count` is how many accounts the set requires, from `1` to `16`, and `from` is a people list that names the accounts that count. Every set has to reach its count. One person can count in several sets, so a payments engineer fills a place in both. The short form `seats: N` means `seats: [{ count: N, from: humans }]`.